Third-party applications listed in Claude's connector directory are called partners, and a member can hand one of them an export of an artifact through the artifact's "Send to …" option. The export is a file that is put behind a temporary link, from which the selected partner can fetch it. Anthropic's Compliance API reports this event at `GET /v1/compliance/activities` as a `ClaudeArtifactSentToPartner` object, whose type is `claude_artifact_sent_to_partner`.

```
GET /v1/compliance/activities?activity_types[]=claude_artifact_sent_to_partner
```